**Q: What counts as a pass for a preserved-thinking migration on the Claude API?**

In the three-arm eval protocol, Arm 3 has two targets. Arm 3 is your fixed harness run with `drop_block`, the setting that drops invalidated `thinking` blocks rather than failing the request on models such as Claude Fable 5.1.

- The test slice shows no `prefix_binding_mismatch` entries. These mark thinking blocks whose recorded conversation no longer matches what you sent.
- The eval score is within noise of Arm 1, the existing score of the harness before any changes.

The score does not have to beat the baseline. Model-check entries are counted separately from the mismatch target. Confirm too that the slice replays thinking on most turns, because a slice that never replays a thinking block gets a perfect zero and proves nothing.